**A stop happened while a call needed my input, so I got `requires_action`. What follows once I answer?**

That depends on whether the stop was the budget. This applies to Claude Managed Agents threads with async tools (beta).

At the budget, your answer leads to one of two outcomes: the script continues, or the server ends it. An idle event with `budget_reached` comes once no script is open.

At any other stop, the stop's own reason never appears on a later idle event, so don't write code that waits for it. A subagent's thread doesn't terminate in this case, and the agent can carry on after your answer or your message.